The deal-lead tier of the deal-team-summary skill, in Anthropic's corporate-legal plugin (anthropics/claude-for-legal), keeps everything in the shorter exec brief and adds four parts. Open issues appear by category as red and yellow one-liners linked to full findings. A progress table gives docs reviewed, coverage, reds, yellows and a status of Complete, In progress or Blocked for each category. Gaps and follow-ups list outstanding supplemental requests and questions to management, and "Next 72 hours" covers upcoming reviews and briefings. The working-team tier uses this structure but gives each finding its full house-format block.